**Who enables content recording in Claude Enterprise, and where**

Once a company has decided how long to keep Claude conversation content and whether to record it for review, someone has to apply those decisions. Switching on the content record, the Compliance API, falls to the Primary Owner of the Claude Enterprise organization. That control and the retention window are both found in the same place, Organization settings.